**`data/ca.crt` and `data/ca.key` in a manual MCP tunnel install**

`data/ca.crt` and `data/ca.key` are the self-signed CA certificate and its RSA 2048 key, produced by one command in the manual Docker Compose flow for MCP tunnels on Claude Platform (research preview). The certificate is valid for 3650 days under the name `mcp-tunnel-ca`. Three `-addext` options spell out the extensions so the CA meets the certificate requirements whatever the distro's `openssl.cnf` defaults are.

```bash
openssl req -x509 -newkey rsa:2048 -nodes \
  -keyout data/ca.key -out data/ca.crt \
  -days 3650 -subj "/CN=mcp-tunnel-ca" \
  -addext "basicConstraints=critical,CA:TRUE" \
  -addext "keyUsage=critical,keyCertSign,cRLSign" \
  -addext "subjectKeyIdentifier=hash"
```